**Runbook: a nightly batch job that uses the advisor tool**

This job submits Messages API requests in which an executor model may consult `claude-opus-5-6` through Claude's advisor tool (beta, type `advisor_20260301`, header `advisor-tool-2026-03-01`).

**1. Estimate input before submitting.** Token counting on a request with the advisor tool reports the executor's first-iteration input tokens and nothing else. Count the same messages again under the advisor model for a rough advisor figure. In Python:

```python
client.beta.messages.count_tokens(model="claude-opus-5-6", messages=messages)
```

The equivalents are `client.beta.messages.countTokens()` in TypeScript, `ant beta:messages count-tokens` in the CLI and `POST /v1/messages/count_tokens` over HTTP.

**2. Review context editing settings.** `clear_tool_uses` is not fully compatible with advisor tool blocks. For `clear_thinking`, a `keep` value other than `"all"` shifts the advisor's quoted transcript each turn and causes advisor-side cache misses, so set `keep: "all"` when the advisor's transcript is cached. The misses add cost and leave advice quality unchanged.

**3. Submit.** Batch processing supports the advisor tool.

**4. Read usage item by item.** Each item has its own `usage.iterations` array. Entries with `type: "advisor_message"` are billed at the advisor model's rates and entries with `type: "message"` at the executor's. Top-level `usage` fields cover executor tokens only.

**5. Continue conversations that wait on your tools.** When the executor called the advisor and one of your client tools in the same turn, expect `stop_reason: "tool_use"` rather than `"pause_turn"`. Run the tool and send the `tool_result` blocks. The pending advisor call executes at the start of that follow-up request.